**A brief overload killed my agent while a long job was running**

*Python SDK, default client settings, async tools on the Claude Messages API. The API was overloaded for a moment, my loop raised, and I lost the job. Is there a recommended setting?*

By default the SDK retries a failed request 2 times. Anthropic's example Python async tool loop configures its client to retry up to 10 times, so that a short API overload doesn't end the loop while a call is running.

Those 10 retries usually take under a minute, or longer if the API says how long to wait. If the last one fails, or the SDK doesn't retry the error, the loop still ends and stops the running work. For work that has to outlast that, catch overload and connection errors and resend while calls are running, with a delay and a limit.